**Holding members on one version while builds are checked**

A release pipeline often needs uploads to be stored without reaching members until each has been checked. In the Plugins API for Claude Enterprise organizations, a pin provides this, and it is permanent: every subsequent build needs a promotion before it is served. The pin comes from naming the desired version, already served or not, in `served_version_id`, which also replaces a pin set another way with an API-set one.

```
POST /v1/organizations/plugins/{plugin_id}

{"served_version_id": "<the version's ID>"}
```